**Checking an MCP server's tools from CI**

*I assumed the MCP Inspector was browser-only, so I was about to write a throwaway script to list my server's tools in a CI job. Am I missing something?*

You are: the MCP Inspector has a command-line client, selected with `--cli`. It is scriptable and machine-readable, and it is intended for CI, shell pipelines and coding agents. To print the tools that a local Model Context Protocol server offers and then exit, run:

```bash
npx @modelcontextprotocol/inspector --cli node path/to/server/index.js --method tools/list
```

The server's launch command follows `--cli`, and `--method tools/list` names the request to send.